**`mcpdo`, the MCP Inspector's connection client**

`mcpdo` is an experimental connection client installed with the `@modelcontextprotocol/inspector` package, the MCP Inspector. It connects to a Model Context Protocol (MCP) server a single time and keeps that connection open. A developer then runs many commands against the connection, which has a name. `mcpdo` is built on the same shared core as the Inspector's web, CLI, and TUI (terminal UI) clients, and it ships in addition to those three.